Tool-use loops ported from Claude Opus 4.8 to Claude Fable 5.2 must not strip, edit, or tidy the model's reasoning before returning tool results. Even a block with nothing in it has to be sent back exactly as received. These are the `thinking` blocks, and Claude Fable 5.2 can place them ahead of the `text` blocks in a Messages API response. Because position no longer identifies the answer, replace any read of `content[0].text` with a check on each block's `type`.